**Interview question: which of two Claude prompts costs more to run?**

*The question.* A tool-using Claude API app has two candidate system prompts. Prompt A is long, fully cached, and padded with background that triggers nothing. Prompt B is short and ends with "verify twice" and "be maximally thorough". Which do you suspect is more expensive per case, and what would you change first?

*A strong answer.* Suspect Prompt B. In measurements on representative benchmark evals, cost followed the extra actions a prompt provoked and not its length. One decomposition put a single additional tool round at about a third of per-case cost, while longer text that triggered nothing was almost free. The two phrases in Prompt B were the costliest patterns measured: +48% per case for "verify twice" and +39% for "be maximally thorough". Together they cost roughly twice what every other measured cost-adding pattern cost in total. The first change is an audit for instructions that cause redundant actions, with word trimming left until later.

*The condition a good candidate adds.* Prompt A's padding is cheap only because it is cached. Without caching, the near-free finding no longer applies. The percentages indicate the likely shape of results and should be re-measured on the app's own eval.

*Follow-up: the product is latency-bound.* Prompting for fewer output tokens then climbs the priority list. Users experience streamed tokens directly as waiting time, so output length governs latency as well as spend.